Priya runs data operations for a market research firm. Over the past month her team has sent many large jobs to Claude through the Message Batches API, and she has been tracking them in a spreadsheet that is always out of date. She wants to ask the service itself what has been submitted.

The Claude API has an endpoint for this, List Message Batches, called with `GET /v1/messages/batches`. It returns all Message Batches within a Workspace, so the answer covers the Workspace the request targets. Results are ordered with the most recently created batches first, which means the job her colleague launched this morning appears near the top and older jobs come later.

```bash
curl https://api.anthropic.com/v1/messages/batches \
    -H 'anthropic-version: 2026-10-21' \
    -H "Authorization: Bearer $ANTHROPIC_API_KEY"
```